**Q: When the API behind my Claude Agent SDK custom tool goes down, I'd like Claude to read something more helpful than a raw exception. How do I control the wording?**

Catch the failure in your handler and return a result with `isError: true`. That optional field signals a tool failure so Claude can react to it, and it lets you compose the message Claude reads instead of surfacing the raw exception. The required `content` array is still part of the result. A TypeScript handler might return:

```typescript
return {
  content: [{ type: "text", text: "The forecast service did not respond." }],
  isError: true
};
```

On a successful call you can omit `isError`, since only `content` is required.